Three days before his anatomy exam, a nursing student wants music to study to, but he does not want to lose half an hour browsing for it. He already has Claude open for revision.

With the Spotify plugin from the Claude marketplace, he can ask for music in the chat itself. According to the plugin's listing, a person who wants music for a run, a study session or a party only has to ask, and Spotify drops the right songs, artists or playlists into the conversation.

He might write, "Find me music for a long study session." He could equally ask for a particular song, artist, album or playlist. Whatever he picks from the results, he plays in Spotify. The same approach would work for his weekend run or for the party after the exam.